**The `limit` query parameter of List Tunnels**

`limit` is an optional number on `GET /v1/organizations/tunnels`, the deprecated Anthropic Admin API endpoint that lists MCP tunnels. It sets the maximum number of tunnels returned in a single page. The default is 20, the minimum is 1 and the maximum is 1000.

```bash
curl "https://api.anthropic.com/v1/organizations/tunnels?limit=100" \
    -H 'anthropic-version: 2026-10-21' \
    -H 'anthropic-beta: mcp-tunnels-2026-05-19' \
    -H "Authorization: Bearer $ANTHROPIC_API_KEY"
```

Removal of the endpoint will follow a migration window, and `/v1/tunnels` on the Claude API is its successor.